**`is added but ignored` followed by `(see the debug log)`**

When `(see the debug log)` stands where a reason would normally be, Claude Code is rejecting the name of the marketplace, the catalog it installs plugins from. Another spelling of a name reserved for official Anthropic marketplaces is one example. The debug log identifies the entry. Remove the marketplace, and if the line includes `Remove it:`, use the command that follows. Adding it back under the same name doesn't work, since Claude Code refuses that name again.